**Q: Our finance team's Excel runs on a European locale and saves CSVs with semicolons between fields. I believe the TRES contacts import skill can still read those. True?**

True. The tres-import-contacts skill in the TRES Finance plugin for Claude Code parses a CSV with a comma delimiter first. If the header row read that way doesn't contain the expected columns (Contact Name, Contact Address and Contact Tag), it retries with a semicolon delimiter. The fallback exists because semicolons are common in European-locale Excel exports. After the header row is read, the skill finds the column positions by matching header names case-insensitively, with whitespace trimmed, and then reads all the data rows.